A consultancy builds software for clients who each have a preferred cloud provider. One client runs on Amazon's cloud, another on Google's and a third on Microsoft's. The technical director wants to standardize on one small model and needs to confirm that every client can reach it.

Claude Haiku 5.5 (`claude-haiku-5-5`), Anthropic's new small model, is available in five places:

- the Claude API
- Claude Platform on AWS
- Claude in Amazon Bedrock
- Claude on Google Cloud
- Claude in Microsoft Foundry

The Amazon client has two routes, Claude Platform on AWS and Claude in Amazon Bedrock. The Google client can use Claude on Google Cloud, and the Microsoft client can use Claude in Microsoft Foundry. Projects with no cloud preference can call Claude Haiku 5.5 through the Claude API.